**Surely each Claude Enterprise organization keeps its own copy of a member's instructions? I planned to compare them organization by organization.**

That comparison would show no differences. In the Compliance API's user preferences endpoint (`GET /v1/compliance/organizations/{org_uuid}/user_preferences`, in beta and limited to Claude Enterprise organizations), both values are account-level settings. The fields are `conversation_preferences` (**Instructions for Claude** in claude.ai) and `cowork_global_instructions` (**Global instructions** in Cowork), and they belong to the person's account, not to one membership.

Suppose Priya is in both an engineering organization and a sales organization on Claude Enterprise, and she saved "Keep answers brief and cite sources." Whichever of the two `org_uuid` values you query, her record carries that identical text.